**Timeline: the support-desk as-tool run in single-agent-loop-kit**

This is the sequence recorded in the plan for the as-tool example run of the support-desk app, in Anthropic's single-agent-loop-kit repository. A variant is one named version of the app scored on the eval. Every variant used the same pinned model, `claude-opus-5`, taken from `KIT_MODEL`.

**Before the session.** The person ran a variant named `probe` at commit 0610370, covering tasks t08 and t09 with one rep each.

**Before the baseline.** The full baseline of 34 conversations was estimated from that probe:

```
estimate.py probe --tasks 17 --reps 2 --heavy 2
```

The heavy count of 2 stood for t09 and t12, the two tasks that give a serial number. The plan warned that the estimate rested on two measured tasks.

**2026-10-09, 13:25 to 13:42 UTC.** The baseline ran at commit 0610370 with 0 harness errors:

```
python3 evals/run_eval.py --variant baseline --reps 2
```

**The one change.** The person picked worklist item 4, calling the `diagnostics` subagent as a tool, ahead of items 1 to 3. The plan gives out variant numbers in the order changes are actually made, so item 4 ran as `v1`, compared with `baseline`.

**2026-10-09, 14:13 to 14:17 UTC.** Tasks t01 and t10 were rerun at 4 reps each, under the variant names `baseline-t01-t10` and `v1-t01-t10`.

**The decision, 2026-10-09.** The person kept `v1`. They asked for the old delegate route to `diagnostics` to stay in the code, so that the branch remained exactly what had been scored (commit 52251d4). The branch was not merged to `main`.

**Where it stopped.** Items 1 to 3 had not been started. Each variant is compared with the last one kept, so the next was to be `v2`, compared with `v1`.